Pre-existing antibodies to a single-chain Fv framework combined with an intravitreal route, efficacy, and portfolio decisions are all reasons for failure that no sequence descriptor measures. They are the reasons behind the failures and safety cases that could be included in the developability reference panel of Binder Gauntlet, a miniprotein binder design skill, whose back-tests page points out that sequences of failed proteins are seldom published. The same page gives each protein's status only so the table can be read; it took the statuses from labels and company statements without re-verifying them.